Whether the citations seen in an AI answer support actual claims is a question that one Claude marketplace skill is designed to evaluate. Screenshots or transcripts of the answers, with dates, serve as its inputs, along with the referenced public sources. In the listing for the SEO Toolkit & AI Visibility - Automations.app plugin, this evaluation is handled by ai-citation-evidence-scoring.